Someone away from their terminal can still reach the MCP skills of an interactive Claude Code session running there, using a phone or a browser. Once connected, asking Claude to use the skill works. Sending the command directly, for example `/docs:pdf report.pdf` for a `docs` server's `pdf` skill, needs Claude Code v2.1.332 or later and can load the skill with no approval prompt. The connection that makes this possible is Remote Control.